**Two pull requests, only one of them routine**

A reviewer at a furniture-moving marketplace has two changes to the agent's packing-rules folder. One corrects a box size in a file. The other gives the folder a friendlier title.

The Anthropic Terraform provider treats these differently for an `anthropic_skill`, the resource that publishes a folder of files as a skill. An apply that changes a file publishes a new version, and `latest_version_id` shows the newest one. Changing `display_name`, or the `name` in `SKILL.md`, replaces the skill and deletes all of its versions.

Turn off deletion protection before either rename. `deletion_protection` defaults to `true`, and while it is on, a plan that replaces the skill fails. The provider reads the setting from state, so apply this line on its own first and make the rename in a later apply:

```hcl
deletion_protection = false
```